**I added the memory tool, Claude sent back a tool call, and then nothing happened. What am I missing?**

The loop. Claude's memory tool (`memory_20250818`) is client-side, so your code must execute each `"tool_use"` block, append the results as a `"user"` message, and call the API again until a response contains no tool uses. A Python SDK outline, following the Claude Cookbook tutorial for Claude Sonnet 4.6 (May 22, 2025, when memory was beta):

```python
while True:
    response = client.beta.messages.create(...)  # messages, memory tool, beta flag
    messages.append({"role": "assistant", "content": response.content})
    tool_results = []
    for content in response.content:
        if content.type == "tool_use":
            ...  # run the command, add its result to tool_results
    if tool_results:
        messages.append({"role": "user", "content": tool_results})
    else:
        break
```

The beta flag is `context-management-2025-06-27`.